**Q: I'd like my UI to show what the agent is up to between tool calls, without showing the reasoning itself. With `"omitted"` the `thinking` field is just empty. Any middle ground?**

Set `thinking.display` to `"updates"`, its third accepted value. It is in beta and needs the `thinking-display-updates-2026-08-18` header.

Reasoning still comes back with an empty `thinking` field, exactly as under `"omitted"`. The difference is that you receive, as text, the short progress updates that Claude Fable 5.1, Claude Mythos 5.1, and Claude Fable 5 write between tool calls. Expect at most one `thinking` block before a tool call.